Order matters when fetching a token for a cURL request to Claude Models on Google Cloud (Google managed). Sign the gcloud CLI in first, with `gcloud init` or with `gcloud auth login`, because the token comes from the CLI's own login. Once that is done, the token can be printed:

```bash
gcloud init
gcloud auth print-access-token
```

The second line, `gcloud auth print-access-token`, is the command that yields the token for cURL.